**Is deleting a plugin over the Claude Enterprise Plugins API any gentler than an admin deleting it in claude.ai? And how long do members keep it afterward?**

It is the same operation with the same result. `DELETE /v1/organizations/plugins/{plugin_id}` permanently removes the plugin along with every version it holds, exactly as an administrator's delete in claude.ai does, and it cannot be undone. Members get no grace period. By the time the response arrives, the plugin, its versions and their files have disappeared from every read, and members are no longer served it.

The delete is all or nothing, because the API has no way to remove a single version. The call needs an Enterprise Admin API key with the `write:plugins` scope, and the API is available to Claude Enterprise organizations only.